`user_profile_id` is an optional string argument of the `anthropic_beta_external_storage` resource in the Anthropic Terraform provider. It names the user profile to bind the storage to. Bound storage can be attached only to Workspaces with that profile, and the bucket's setup must name the same ID. The binding can't be changed later; changing the argument in Terraform destroys and re-creates the resource.